**Check what a tool returns before answering it early**

An application decides for each call whether to reply at once with `status: "running"` and deliver the output later, which is how async tools work on the Claude Messages API. The output's type can settle that decision. Running results and late results follow the normal `content` rules for `tool_result` blocks, so most output can be deferred. One kind can't be, and for it the call gets no running result: wait for the tool to complete and answer with a single final result. That kind is the `tool_reference` block.